Which Service names the egress gateway is given depends on whether your Kubernetes objects kept their old names. This concerns self-hosted Claude Managed Agents first installed at release 0.15.0 or earlier. With `earlierNames: true` the pair is `cma-onprem` and `cma-onprem-egress`, while `earlierNames: false` calls for the pair shown here:

```yaml
egress:
  gateway:
    serverService: cma-server
    serverEgressService: cma-server-egress
```

Every sandbox values file containing `egress.mode: gateway` needs both `egress.gateway.serverService` and `egress.gateway.serverEgressService`, and leaving the Services unnamed makes `helm upgrade` fail.